**Does the mcp-builder checklist want me to build every possible tool? And can I name my Python MCP server whatever I like, say "GitHub Server v2"?**

No on both counts. The Implementation Quality checklist in the Python MCP guide of Anthropic's mcp-builder skill asks for a focused implementation, meaning that the most important and valuable tools are the ones built. Each of those tools needs a descriptive name and documentation. The server's own name has to follow the format `{service}_mcp`, in lowercase with underscores, and the guide's naming rules exclude version numbers and dates. A GitHub integration built with FastMCP, the MCP Python SDK's high-level framework, would be initialized like this:

```python
mcp = FastMCP("github_mcp")
```

Other names that fit the pattern are `jira_mcp` and `stripe_mcp`.